`research-start`, a skill in Anthropic's legal-clinic plugin for law school clinics, includes secondary sources in the research roadmap that it builds. Its examples are a state practice guide, relevant CLE materials, and law review notes on the specific issue if that issue is contested. The skill labels them "for framework, not to cite": they orient the student before the move to primary sources.